**Sorting text replies for a chain of vet clinics**

Pet owners answer appointment reminders with messages like "yes", "can we do Friday?" or "cancel pls". A developer has been matching keywords to sort them, and the rules break daily. Messages arrive in bulk, the front desk needs them sorted at once, and the budget is small.

This calls for an efficiency-first start on Claude Haiku 5.5, a faster and more cost-effective Claude model. The approach is best for initial prototyping and development, tight latency requirements, cost-sensitive implementations and high-volume, straightforward tasks.

He implements the sorter with Claude Haiku 5.5, tests it thoroughly on real replies, and evaluates whether performance meets the clinics' requirements. An upgrade follows only if a specific capability gap shows up. Working this way allows quick iteration and lower development costs, and for many common applications it is often sufficient.